**Q: How big should the image be that I send back for a `zoom` request? And may I stretch it to fill the frame?**

Don't stretch it. For the `zoom` member of Claude's computer use toolset (`computer_toolset_20260801`), capture only the requested `region` from the display at full resolution. Then scale that capture so it fits within the dimensions you normally use for screenshots, keeping its aspect ratio unchanged.

```json
{ "region": [100, 200, 400, 350] }
```

That input describes an area 300 wide and 150 tall, so the returned image stays twice as wide as it is tall. The full-resolution capture is what lets Claude read details that a downscaled screenshot loses, such as button labels, status-bar text, tab titles, line numbers and file names in a sidebar.